A `browser_state` block, used in results for the Claude API's browser use tool (`browser_toolset_20260801`), lists open tabs in its `tabs` array:

```json
{"type": "browser_state", "tabs": [{"tab_id": "tab-1", "title": "Documentation", "url": "https://example.com/docs", "active": true}]}
```

`tabs` holds the complete inventory of tabs that are open after the call, not a delta against an earlier result. The array is allowed to be empty. Whenever it has entries, exactly one of them carries `"active": true`, which identifies the active tab.